A command-line file organizer in Go asks "allow this?" in the terminal before Claude deletes a file. It behaves well until Claude requests three deletions in one turn. The prompts then print on top of each other, and the developer cannot tell which answer went to which file.

The cause lies in `BetaToolRunner`, the beta tool loop in the Anthropic Go SDK's `toolrunner` package: the handlers for the tool calls of a single turn run concurrently. An approval check has to live in the handler, because the surrounding loop cannot deny calls, so that check may be entered several times at once and must be safe to call in parallel.

Ordinary Go locking in the developer's own code handles it, where `askUser` is the terminal prompt:

```go
var mu sync.Mutex

func approved(path string) bool {
    mu.Lock()
    defer mu.Unlock()
    return askUser(path)
}
```